For a person who has not used QuickBooks before, getting started involves creating a company and connecting a bank. The Claude marketplace listing that offers this asks "New to QuickBooks?" and answers: "Create your company right in Claude and connect your bank to get started." That listing belongs to Intuit QuickBooks, the plugin for QuickBooks Online bookkeeping in Claude.